**`forceLoginMethod`, `forceLoginOrgUUID`, and `forceLoginGatewayUrl` with a gateway credential**

These three Claude Code keys must stay out of managed settings that also supply a credential for an LLM gateway. Setting `forceLoginMethod` or `forceLoginOrgUUID` to any value at all blocks `ANTHROPIC_API_KEY`, `ANTHROPIC_AUTH_TOKEN`, and `apiKeyHelper` at startup. Those are the two static-key variables and the key-fetching command through which Claude Code authenticates to a gateway with a key. Once they are blocked, developers can't proceed.